**How a destructive argument can run unreviewed in auto mode**

An allow rule like `Bash(git push *)` remains active in Claude Code's auto mode by default, so a matching command may never reach the classifier, even when it carries a destructive argument that the rule's prefix didn't foresee. Auto mode disables only some of the rules capable of running arbitrary code, among them the tool-wide `Bash(*)` and interpreter or shell-wrapper prefixes like `Bash(python *)`. This is the behavior when `autoMode.classifyAllShell` is `false`, its default. That key needs Claude Code v2.1.193 or later and acts differently in Code Mode sessions.